**Same tool name, new definition**

Midway through a Claude Haiku 5.5 conversation, a tool's definition changes while its name stays put. Editing the `tools` set invalidates earlier reasoning under preserved thinking, so an append-only route is needed. Two related cases share the need: a tool discovered after the session began, and a connector that lists its tools again. After confirming availability on the platform pages, a developer can handle all three with the Claude API beta `inline-tools-2026-09-15`.